The AI Department Scorecard at Jamf, an interactive HTML dashboard that the company's AI program team built with Claude, has driven specific decisions, according to Anthropic's case study. It identified a department that had low access despite strong training completion. It surfaced a training gap, which led to a gamification initiative. It also helped Jamf, a company that manages and secures Apple devices, redistribute licenses to the employees who needed them.